The lobby screen at a coworking space shows AI headlines, fetched by a Python job that has Claude search the web. Occasionally the job returns before the headlines are written.

The Claude Messages API sets `stop_reason` to `pause_turn` when its server-side loop for server tools, here web search, reaches the iteration limit of 10 per request by default. The job continues by resending the original question with the paused content as the final `assistant` message and the same tool definition:

```python
if response.stop_reason == "pause_turn":
    messages = [
        {"role": "user", "content": "Search for latest AI news"},
        {"role": "assistant", "content": response.content},
    ]
    continuation = client.messages.create(
        model="claude-opus-5-6",
        max_tokens=4096,
        messages=messages,
        tools=[{"type": "web_search_20250305", "name": "web_search"}],
    )
```

This code sends no container ID, which a response with a `container` would also need. It covers requests without Resumable Messages (beta), which use a resumption token.